**Q: What exactly does claude-automation-recommender inspect in my repo before it recommends anything?**

In Phase 1, Codebase Analysis, this skill from Anthropic's claude-code-setup plugin has Claude gather project context. Claude detects the project type from manifest files, greps package.json for known dependencies, checks for existing Claude Code config in `.claude/` and `CLAUDE.md`, and lists common directories:

```bash
# Detect project type and tools
ls -la package.json pyproject.toml Cargo.toml go.mod pom.xml 2>/dev/null
cat package.json 2>/dev/null | head -50

# Check dependencies for MCP server recommendations
cat package.json 2>/dev/null | grep -E '"(react|vue|angular|next|express|fastapi|django|prisma|supabase|convex|stripe)"'

# Check for existing Claude Code config
ls -la .claude/ CLAUDE.md 2>/dev/null

# Analyze project structure
ls -la src/ app/ lib/ tests/ components/ pages/ api/ 2>/dev/null
```

The dependency search feeds the MCP server recommendations that come in Phase 2.